Deleting `secrets.env` during a Kubernetes install of self-hosted Claude Managed Agents doesn't lose the database password. That password, produced by `openssl rand -hex 32`, was given to the PostgreSQL login role `cma_server` when an administrator created the role, granted it to `CURRENT_USER`, and created the `cma_server` database owned by it. A copy persists in the cluster as `PGPASSWORD` in the Secret `cma-server-db`:

```bash
kubectl -n cma-server create secret generic cma-server-db --from-env-file=/dev/stdin <<EOF
PGPASSWORD=$PG_PASSWORD
EOF
```